"RAG and Agentic Search" is a module of the Claude Academy course "Building with the Claude API". RAG is short for retrieval augmented generation. The module has seven lessons: Introducing Retrieval Augmented Generation, Text chunking strategies, Text embeddings, The full RAG flow, Implementing the RAG flow, BM25 lexical search, and A Multi-Index RAG pipeline. It sits between the tool use module and the "Features of Claude" module.